A knowledge base ID, read from the knowledge base overview in Amazon Bedrock, is the end product of a short console procedure. It starts at "Knowledge base" and "Create knowledge base", followed by naming, where "Create a new service role" can stay selected. A source and location are chosen, then an embedding model, then "Quick create a new vector store" before the final confirmation. Amazon S3 and Titan Text Embeddings 2 are the example choices for source and embedding model in the README of Anthropic's Claude Customer Support Agent quickstart.